**Labeling a Workspace with your own key-value pairs**

An organization can label a Claude API Workspace with pairs that it defines itself, such as a team or a project. Both the key and the value are strings. A key like `anthropic_team` is not allowed, since no key may start with `anthropic`. The labels are sent in the `tags` parameter, a string map or null, of the beta Update Workspace method at `POST /v1/organizations/workspaces/{workspace_id}`.

```json
{ "tags": { "project": "chat-assistant" } }
```